**I assumed the skill called "control" in the UpHome Control plugin is there so Claude can adjust heating zones and controllers. Have I got that right?**

No. Despite its name, the `control` skill is guidance about answering questions, and the UpHome Control plugin for Claude is read-only. According to its description in the Claude marketplace, the skill explains how to answer questions about UpHome projects, buildings, apartments, controllers, heating zones and meters with the UpHome Control connector. It also covers how to connect that connector, the plugin component that connects to `ai.up.homes`. Heating zones and controllers are therefore subjects you can ask about through the plugin, which is for UpHome customers in the European Union.